**DataRobot Agent Skills: Scope and Contents**

DataRobot Agent Skills is a plugin in the Claude marketplace, listed at claude.com/marketplace/plugins/datarobot-agent-skills. Its listing describes it as a set of DataRobot skills for AI/ML (artificial intelligence and machine learning) workflows and names nine areas: model training, deployment, predictions, feature engineering, monitoring, explainability, data preparation, App Framework CI/CD, and external agent monitoring.

Under the heading "What's included," the listing shows these skills, each with a description of what it does or when it applies:

- `datarobot-agent-assist`
- `datarobot-agent-assist-build`
- `datarobot-agent-assist-simulate`
- `datarobot-agent-llm-selection`
- `datarobot-app-framework-cicd`
- `datarobot-data-preparation`

Two of them illustrate the range of tasks involved. The first, `datarobot-data-preparation`, matches the data preparation area in the plugin's summary. It supplies tools and guidance for data upload, dataset management, data validation, and getting data ready for DataRobot projects. According to the listing, it is the skill to use when uploading datasets, managing data, or validating data for DataRobot.

The second, `datarobot-agent-llm-selection`, concerns agent applications. It applies when a user wants to configure LLM (large language model) integration for a DataRobot agent application. The listing says that the skill helps with two kinds of change: replacing the LLM model, and switching between the LLM integrations that the project supports. LLM Gateway is one of those integrations.